`organization_ids[]` and the `created_at` range parameters control the breadth of `GET /v1/compliance/apps/sessions/remote`, the Compliance API's cloud session list for Claude Enterprise. Omitting `organization_ids[]` includes every claude.ai organization that the Compliance Access Key can read, and supplying up to 500 values narrows the scope to those. The four time parameters are `created_at.gte`, `created_at.gt`, `created_at.lt` and `created_at.lte`, each taking an RFC 3339 timestamp such as `2026-06-01T00:00:00Z`.